You send a request to claude-fable-5 and get back an ordinary finished reply, with `stop_reason` set to `end_turn` and `stop_details` set to `null`, yet claude-opus-4-8 wrote it. That outcome is expected with server-side fallback, a beta feature of the Claude API: the first model refused and the second one took over. The response credits whichever model produced the message it returns, so the value `"claude-opus-4-8"` appears in the top-level `model` field in place of the model you requested.